**How to follow a Claude Managed Agents launch, call by call**

These steps collect the API calls that the launch-your-agent skill maps to Claude Managed Agents primitives for an on-demand run.

1. **Create the agent.** `POST /v1/agents` takes the name, model and system prompt. The same call carries `tools[]` with their permission policies, `skills[]` (xlsx, docx, pptx, pdf or custom) and any `multiagent` coordinator plus roster. The skill writes `multiagent` into `agent.json` only when it is earned. Agents are versioned, so an update yields a new version.
2. **Create the environment.** `POST /v1/environments` sets packages and networking.
3. **Prepare files and memory if the job needs them.** Eval cases and inputs already on hand are uploaded through the Files API at `/v1/files`. An agent that should learn gets a memory store from `POST /v1/memory_stores`, attached through the session's `resources[]`.
4. **Start a session.** `POST /v1/sessions` serves on-demand runs and every eval run. The skill keeps the IDs in `IDS.env`.
5. **Send the Outcome.** An Outcome states what "done" looks like with a `description`, a rubric, a grader and an iteration bound, `max_iterations`. It travels as a `user.define_outcome` event, and the skill stores it in `outcome.md`, `first_prompt.txt` and `kickoff.json`.
6. **Steer and watch.** Kickoff, steering, interrupts and confirmations are all events sent with `POST /sessions/:id/events` and observed over an SSE stream. The live view stays in the Console, and the skill's overview page has no card for it.
7. **Retrieve the outputs.** List files with `?scope_id=` on `/v1/files`, then download them.

```
POST /v1/agents
POST /v1/environments
POST /v1/memory_stores
POST /v1/sessions
POST /sessions/:id/events
```